**Q: What privacy settings does the Zoom plugin's co-browsing guide show under privacy compliance?**

The customer support co-browsing guide in the partner-built Zoom plugin (`anthropics/knowledge-work-plugins`) gives one example, which it labels as GDPR/CCPA compliant data handling for Zoom Cobrowse:

```javascript
// GDPR/CCPA compliant data handling
const privacySettings = {
  piiMask: {
    maskType: "custom_input",
    maskCssSelectors: ".pii-mask"
  },
  sessionRecording: false,  // Don't record sessions
  dataRetention: "24h"      // Auto-delete session logs
};
```

It combines three measures. The `piiMask` block hides fields carrying the `.pii-mask` class from the agent. Setting `sessionRecording: false` means sessions aren't recorded, and `dataRetention: "24h"` is there to auto-delete session logs, as the guide's code comments explain.